Migration guides on Claude Platform have a defined audience and purpose. The audience is developers whose applications are built on previous Claude versions, and the purpose is getting those applications onto the latest Claude models. Here, "migration" means changing which Claude model an application uses. The guides are organized by destination model: Claude Opus 5.6, Claude Sonnet 5.6, Claude Haiku 5.5, and Claude Fable 5.2 with Claude Mythos 5.2.